# The reading room analogy: how an Agent Skill reaches Claude's context

An Agent Skill is a directory that holds a `SKILL.md` instruction file and, optionally, reference files and scripts. A closed-stack library, where readers browse a catalog and request individual volumes, is a useful picture of how Claude works with it.

**The catalog.** Every `SKILL.md` has YAML frontmatter with a `name` and a `description`. At startup, those two fields from all Skills are placed in the system prompt. They are the catalog cards; the body of `SKILL.md` and the other files have not been loaded.

**The request desk.** Skills run in a code execution environment that provides filesystem access, bash commands and code execution. When Claude needs `SKILL.md` or another file, it fetches that file from the filesystem with bash Read tools.

**The stacks.** Consider a Skill with this layout:

```text
bigquery-skill/
  SKILL.md          overview, points to reference files
  reference/
    finance.md      revenue metrics
    sales.md        pipeline data
    product.md      usage analytics
```

A user asks about revenue. Claude opens `SKILL.md`, finds the pointer to `reference/finance.md`, and calls bash to read that single file. `sales.md` and `product.md` stay on the shelf and cost zero context tokens until a task calls for them. Loading only what the current task requires is called progressive disclosure, and the filesystem-based model is what makes it possible.

**Where the analogy stops.** A book has to be read to be useful, but a utility script does not. Claude can run a script through bash without bringing its full contents into context, and the tokens consumed are those of the script's output alone.